A deal lead has just finished setting up post-closing tracking for an acquisition and notices that none of the target's contracts appear yet. He wonders whether something failed.

Nothing went wrong. After `--init`, the integration-management skill in the corporate-legal plugin of Anthropic's claude-for-legal repository shows a summary with the close date, the Required Consents deadline and days remaining, and the rep survival expiry. It counts workplan items by legal-owns and legal-supports, Required Consents from the purchase agreement (PA) schedule, and Desired Consents, which come from diligence and have no PA deadline. Contracts are imported separately, and the summary says so:

```
Contract assignment: not yet imported — run --contracts to populate
```

His next step is to import the contract list:

```
/corporate-legal:integration-management --contracts
```

He then runs the skill with `--report` to see his first status summary.